A veterinary clinic's Java app uploads a weekly on-call rota PDF so that Claude can tell staff who covers which shift. Each rota is useful for seven days, and the developer has been running a scheduled job that hunts for old ones.

The Claude Files API, which stores uploaded files that messages can reference by ID, lets a file receive a lifetime when it is uploaded. In the Java SDK (2.56.0 or later, `client.files()` with no beta header), that lifetime is set with `.expiresInSeconds(...)` on `FileUploadParams.builder()`:

```java
FileMetadata rota = client.files().upload(
    FileUploadParams.builder()
        .file(Paths.get("/path/to/rota.pdf"))
        .expiresInSeconds(604800L)  // 7 days
        .build());
```

The countdown begins at the upload, so a rota uploaded on Friday expires the following Friday even if nobody asks about it until Monday. The value can't be changed later. Expiry is not a guaranteed-deletion control.